**Who can do what in risk detection: questions and answers**

Risk detection in self-hosted Claude Managed Agents reviews agent sessions and flags risky ones. Its actions are split among the `admin`, `developer` and `user` roles.

*Can a developer start a check?* Yes. Running a check is open to `admin`, `developer` and `user` alike.

*What is reserved for `admin`?* Turning risk detection on or off, selecting the agents to review, seeing what a check cost, and dismissing a session.

*What does dismissing do?* **Dismiss session** clears a session's flag for everyone in the workspace, unless a later review flags the session again. The dismissed session is left out of emails and no longer counts toward automatic pause. There is no way to undo a dismissal.

*Who controls automatic pause?* Automatic pause, under which risk detection pauses an agent, can be turned on only by an administrator. High risk sessions created in the last 24 hours count toward it.

*Who can resume a paused agent?* That depends on who paused it. Pausing and resuming are available to anyone who can update the agent. The exception is an agent paused by risk detection or by an administrator, which only an administrator can resume.

*How do I stop receiving the emails?* Messages arrive when a daily check finds new high-risk sessions and when risk detection pauses an agent. Ask an administrator to take your address out of `mail.recipients` and apply the change. If nobody should get email, the `mail` section has to be removed, since the server won't start with an empty list.